An unreliable floor plan is not something to work around by guessing labels. If the drawing cannot be read reliably, Claude's instruction is to halt setup of the plant schematic and ask the user for a clearer one. The condition is recorded as read confidence `poor`, below `clean` and `partial`, and the rule is one of the failure modes defined for the floor view in the daily-production-report skill of Anthropic's Claude for Manufacturing plugin.